**Q: When our parent organization was enrolled in centralized management, some people got parent-level roles. Can the Claude Compliance API show me who got what?**

Check the `members` array on the `parent_organization_centralized_management_enrolled` activity returned by `GET /v1/compliance/activities`. It lists the members granted parent-organization roles at enrollment. Each entry has a `role`, which is `"admin"`, `"owner"` or `"unspecified"`, and a `user_id`, which is the tagged ID of the member's account.

With placeholder IDs, the array looks like this:

```json
{
  "members": [
    { "role": "owner", "user_id": "<tagged ID>" },
    { "role": "admin", "user_id": "<tagged ID>" }
  ]
}
```

The `members` field is optional, so write your code to cope with an enrollment activity that doesn't include it.